Sprint planning at an elevator-maintenance firm includes a five-day estimate for capturing human sign-offs on Claude security items in the firm's security information and event management (SIEM) system. The developer who gave the estimate also maintains a collector that pulls every entry of the Compliance API Activity Feed into that SIEM.

That collector already brings in the data. Changes recorded by the Security posture page (claude.ai Organization settings) are part of the Activity Feed, so an organization ingesting the whole feed has them. The feed records an activity when someone attests to a control, changes an attestation, or clears one, and sometimes when one ends automatically. The Compliance API must be enabled first. Recording applies to a Claude Enterprise organization with Security posture available whose parent organization has the Compliance API enabled. Reading requires the `read:compliance_activities` or `read:org_audit` scope.